The Guest Lecture Series: Leadership in Engineering draws its speakers from outside guests invited by Anthropic. According to Anthropic, these are leaders who have built and scaled engineering organizations at "some of the world's most influential technology companies." They were asked to share the lessons that have helped them lead as AI changes engineering roles. The series carries a disclaimer: "Views expressed are the speakers' own, not Anthropic's."